**Questions and answers about the AgentMail connector for Claude**

*What is AgentMail?*
It is a product that gives AI agents email inboxes of their own. The Claude marketplace lists it as a connector, and its tagline there is "Email inboxes for AI agents."

*Who can use the connector, and for what?*
Either an agent or a user in Claude can create a dedicated inbox on the fly. Once the inbox exists, email can be sent, received, replied to and forwarded. Full thread context, drafts and attachments are included, and the work is done entirely through tool calls.

*Why would an agent need an inbox of its own?*
AgentMail's listing argues that the product turns email into a first-class channel for agents, one that serves for identity as well as communication. It gives three examples of what this allows: signing up for services, coordinating with people, and talking to other agents.

*Does Claude need an AgentMail API key?*
No API key is required in Claude. The connector authenticates through OAuth, and the identity it uses is the one that the user holds in the AgentMail console. According to the listing, connecting takes seconds.

*Where does someone get that identity, and does signing up cost anything?*
Sign-up takes place at console.agentmail.to, and it is free.